For weeks a sales operations agent mostly looked up single records. Lately, a revenue analyst notices, it reaches for a different tool, and its summaries read differently. No alert has fired, so she wonders whether to mention it.

She should, according to Anthropic's Zero Trust for AI Agents guide. It says an agent that suddenly favors different tools or produces outputs with changed characteristics warrants investigation even if no single action triggers an alert.

The guide calls the measure behavioral conformance: tracking whether agent actions align with intended policies and expected patterns. Teams establish behavioral baselines during controlled deployment and then measure drift over time. The key indicators it lists include tool usage patterns, output characteristics, and decision distributions. The analyst has spotted changes in the first two.